**When did Claude Desktop on third-party get a browser?**

Anthropic's Claude changelog announced it on Sep 17, 2026. The entry, titled "Built-in browser now available in Claude Desktop on third-party (3P)", said that admins could now turn on a built-in browser for two kinds of session in the app: Cowork sessions and Code sessions. The "third-party" or "3P" label refers to the version of Claude Desktop that sends model inference through a provider the organization configures. The changelog filed the announcement under the Desktop surface and the IT and admins department, which fits how the feature is activated, since turning it on is an admin's decision.